**Telling a researcher's events apart from the lead's**

A lead agent delegates to a researcher, and you want to read what the researcher did without sorting through the lead's activity. Multiagent sessions in the Claude Managed Agents beta allow this because every agent's events flow on a separate stream. The same unit is what you list to see who is working, interrupt or archive, and work across when handling tool permissions for several agents. It's called a session thread, and each agent in the session works in one.